**`BetaClaudeCodeManagedSettingsConfiguration`**

`BetaClaudeCodeManagedSettingsConfiguration` is the object returned by Update Claude Code Managed Settings Configuration, a beta Claude API endpoint for Claude Enterprise organizations. An example `200` response has `type` set to `"claude_code_managed_settings_configuration"` and contains `mode`, `mode_updated_at`, `rbac_group_order` and `rbac_group_order_version`:

```json
{
  "mode": {
    "type": "organization"
  },
  "mode_updated_at": "2019-12-27T18:11:19.117Z",
  "rbac_group_order": [
    "rbac_group_012rppKaSVsmTo6NqRDXQXNF"
  ],
  "rbac_group_order_version": "rbac_group_order_version",
  "type": "claude_code_managed_settings_configuration"
}
```